**Q: I thought Claude Code only changes models if I set `--fallback-model`. I never did, yet it switched when my provider refused the model. Bug?**

That's expected behavior. A configured fallback model chain isn't required for this kind of switch. Claude Code can retry on another model when the Anthropic API, Amazon Bedrock, Google Cloud's Agent Platform, or Microsoft Foundry refuses the model you asked for.

Two more providers depend on your version: on Claude Code v2.1.354 or later, the switch can also happen when Claude Platform on AWS or Claude Models on Google Cloud (Anthropic managed) refuses the model.

You'll see `Switched to <fallback> because <model> is not available` when it occurs. Run `/model` to pick a model that your account can use.